**Q: We run a defensive portfolio, mostly. How does the strategic-value screen in `/ip-legal:invention-intake` treat that compared with other patent strategies?**

The skill, from the ip-legal plugin in Anthropic's claude-for-legal repository, checks the invention against three strategies. For a defensive strategy (build to protect FTO, freedom to operate), it asks whether competitors are filing in that technology area, since a defensive filing where nobody files is "a wasted spend." An offensive strategy (build to assert) raises different questions: is the asset assert-worthy, and is this a landscape where you would want to sue? The skill notes that a narrow, easily designed-around patent has lower offensive value than a broad mechanism claim. Under a licensing or revenue strategy, it asks whether the invention is licensable, who would pay for it, and under what circumstances.